A custom HTTP client on an Anthropic SDK client, set for example with `http_client` in Python or `fetch` in TypeScript, doesn't bypass middleware. Middleware is the code you register to inspect or replace outgoing requests and incoming responses. The request travels through the "before" code of every registered middleware, and only then does it reach the HTTP client, including one you supplied yourself.